In the Compliance API for Claude Enterprise, Delete file handles chat files and project files, but it does not reach into a chat's session in the cloud. A copy of the file held in such a session stays after the call succeeds. Deleting the chat goes further, because it deletes the sessions that were started for that chat. Its reach ends at that first level: if one of those sessions started another session, the second session is not deleted with the chat.